**Q: My teammate asked me to script our organization's federation rules in Python, and I've never touched that part of the Anthropic SDK. How do I see the rules and edit one?**

A: Start from `client.beta.organization.federation.rules`, a beta resource in the Anthropic Python SDK backed by /v1/organizations/federation_rules. To see the rules, call `list(**params)`, a GET on that path that returns `SyncPageCursor[BetaFederationRule]`. To load one, call `retrieve(federation_rule_id)`, which is GET /v1/organizations/federation_rules/{federation_rule_id}. Editing uses `update(federation_rule_id, **params)`, a POST to the same per-rule path, and `create(**params)` adds a rule with a POST to /v1/organizations/federation_rules. `create`, `retrieve` and `update` each return a `BetaFederationRule`.

```python
rules = client.beta.organization.federation.rules.list()
rule = client.beta.organization.federation.rules.retrieve(federation_rule_id)
```

In the snippet, `client` is your SDK client.